Network egress permissions, the rules that govern outbound network access, are respected by Claude Cowork as they are currently set. They have an important exception: they don't apply to the web fetch tool, the web search tool or MCPs, including Claude in Chrome. Web fetch runs server-side and is limited to search results and URLs that the user has shared. Cowork carries unique risks because of its agentic nature and its internet access.